**Review of a go-live runbook for an EFS workspace**

A team drafted this runbook for Enterprise Frontier Safeguards (EFS), the Claude Platform beta. The bucket is the one chosen under **Sealed Safety Data storage**, which receives encrypted prompts, responses, and model reasoning.

```text
1. Set the organization policy to require our key; register the key next week.
2. Replay production requests to test the new workspace.
3. Go live as soon as an object shows up in the bucket.
4. Reuse the bucket that workspace A already writes to; run step 3 as usual.
5. Confirm the key's audit log has one Anthropic call per request.
```

**Line 1** has the order backwards. The organization-wide policy for new workspaces is an optional part of setup, but if you use it, register the customer-managed key (or add the bucket) before requiring it. Otherwise no one can create a workspace that keeps Sealed Safety Data.

**Line 2** should use test requests that contain no sensitive data.

**Line 3** lacks a location and a delay. The objects to look for land under `slab/` or `safeguards-data/slab/` after the bucket selection takes effect. Real traffic waits until 10 minutes after the first new one.

**Line 4** breaks the test. With workspace A writing to the same bucket, a fresh object says nothing about whether the new workspace's selection is active. Replace the check with a question to the Anthropic account team before real traffic flows.

**Line 5** will fail on a healthy setup. After the key takes effect, Anthropic's calls appear in its audit log, but they aren't one per request.